In a large monorepo, the payments team works under `payments` and the billing team under `billing`. An engineering manager wants Claude Code to recommend the finance plugin to anyone whose session runs in those folders, whatever files they open.

The `cwd` relevance signal matches on location. It is an array of glob patterns that Claude Code matches against the session's working directory, and it goes in the plugin's entry in `marketplace.json`:

```json
"relevance": {
  "signals": {
    "cwd": ["payments", "billing"]
  }
}
```

Inside a git repository, each pattern is also matched against the working directory's path relative to the repository root, and every pattern covers the directory and everything under it. The limit is 10 patterns of 256 characters each. Exceeding it invalidates the whole plugin entry. Terminal users see suggestions only once the marketplace is allowlisted in managed settings.